Using zero data retention (ZDR) or calling Claude through a cloud platform is a reason to run a data retention check when adopting one of Anthropic's December 2026 models. The model in question needs data retained for 30 days unless the organization is eligible to run it under ZDR. This condition applies to Claude Opus 5.6, so an organization in either situation should confirm that it satisfies the requirement.